A finance analyst forwards Lena a cloud bill that still lists disks from an agent project she shut down last month. While checking, Lena notices that nobody recorded what happened to the project's credential either.

The project ran Claude Managed Agents sandboxes on Kubernetes with the `cma-sandboxes` Helm chart, and three leftovers are worth checking at removal. A sandbox claim that remains keeps its volume, which is why the teardown includes `kubectl -n cma delete sandboxclaims --all` and a check that `kubectl -n cma get sandboxes,pods,pvc` finds nothing. A storage class set to `Retain` keeps the backing disk, which would explain disks that outlive the install. Finally, the environment key should be revoked, unless the environment is moving elsewhere.

Lena's environment is not moving, so she revokes the key and looks up which storage class the volumes used.